Couples plan weddings over months in a single running chat. As the history swells, the app's developer deletes the oldest messages before each request, and the agreed budget and guest count disappear with them.

Compaction, a beta feature of the Claude API, is built for long multi-turn conversations like this. It summarizes earlier context on the server, and it starts automatically once input tokens reach the compaction trigger, which defaults to 150K. The supported models are Fable / Mythos 5/5.1/5.2, Opus 4.6+ and Sonnet 4.6+.

In the Python SDK it is enabled on `client.beta.messages.create(...)`, for example with `model="claude-opus-5-6"`:

```python
betas=["compact-2026-01-12"],
context_management={"edits": [{"type": "compact_20260112"}]},
```

When compaction runs, the API returns a `compaction` block that must go back on subsequent requests. The app therefore appends the whole `response.content` to its history, not only the text.